Every Monday a small construction firm's office manager faces the same pile: messages that need answers are mixed with notices, replies take too long to write, and unimportant mail crowds the inbox. He wants one tool that addresses all three problems.

The Claude marketplace listing for Superhuman Mail says the plugin "helps you stay on top of email" through three features, and each matches one of his complaints. Auto Labels separates what needs a reply from what is FYI. Auto Drafts writes draft replies in the user's own voice so that responses go out faster. Auto Archive moves low-priority emails out of the inbox without deleting them. The listing presents Superhuman Mail as an email and calendar assistant for Gmail and Outlook, added to Claude from its marketplace page.